**Q: I'm on v1 of the MCP TypeScript SDK. TypeScript already has types, so how am I supposed to check tool inputs when the server is actually running?**

Use Zod, a library that provides runtime type validation. The Node/TypeScript MCP server guide in the mcp-builder skill (anthropics/skills repository) builds schemas with `z.object({...})` and chains validators that accept custom error messages:

```typescript
import { z } from "zod";

const CreateUserSchema = z.object({
  name: z.string()
    .min(1, "Name is required")
    .max(100, "Name must not exceed 100 characters"),
  email: z.string()
    .email("Invalid email format"),
  age: z.number()
    .int("Age must be a whole number")
    .min(0, "Age cannot be negative")
    .max(150, "Age cannot be greater than 150")
}).strict();
```

That guide covers v1 of `@modelcontextprotocol/sdk` and is meant only for projects that already depend on v1. For new servers, it points readers to its v2 guide.